**Sending audio or files to Claude with the OpenAI SDK**

Attaching a recording or a file to a Chat Completions message won't work when an official OpenAI SDK is pointed at the Claude API. Anthropic's OpenAI SDK compatibility layer supports neither kind of input, and it fails the request with a 400 error instead of skipping the attachment. When tracking down such an error, look through the messages for a content part of the `file` or `input_audio` kind.